A DLP (data loss prevention) deployment of Inference hooks has the Claude Enterprise organization's AI security server forward the conversation transcript to a DLP scanner and deny prompts that carry regulated or classified material. Two limits shape the design. Verdicts are allow or deny only, so the server can't redact or rewrite a prompt and let the remainder through. Prompt checks also don't inspect image-only content, such as a screenshot of a document, because prompt frames hold no raw image bytes.